Prospecting, enriching work contacts and automating go-to-market (GTM) workflows are the jobs covered by one plugin in the Claude marketplace. The same plugin follows account signals such as a company's hiring, its funding and news about it. That plugin is Deepline, and its marketplace page offers an "Add to Claude" link.